**The plugin vanished right after an upload**

Members report that an organization-owned plugin disappeared moments after your Plugins API upload. In a Claude Enterprise organization with content scanning on, an unpinned plugin normally serves an API upload at once, while the scan is still running in the background. The plugin is withheld, with no fallback to a previous version, and returns only when `content_scan` shows `completed` with `pass` or `warn`. To avoid the gap in future, choose the served version before uploading so that members stay on it. That step is irreversible and is called pinning.